Translators for a walking-tour app's staff console have asked for the full list of phrases explaining why Anthropic limited a tour operator. The developer needs the possible causes, plus a plan for any that appear later.

On a Claude Platform user profile, each entry in `enforcement_actions` has a `type` of `restriction` or `ban` and a `reason` stating why Anthropic opened it. The reasons are `unsupported_region`, `fraud_or_abuse`, `high_harm`, `usage_policy_violation`, `account_compromise` and `unspecified`.

Anthropic can add values to these enforcement fields, so six translated phrases aren't enough. The console needs a seventh, generic one for anything unrecognized. In Python, with `entry` as one parsed action and `phrases` as the app's own dictionary of translations:

```python
text = phrases.get(entry["reason"], phrases["fallback"])
```

Code that branches on `type` needs a default case as well.